# Design Note: One Verdict Function for Three Frame Kinds

An Inference hooks AI security server (Claude Enterprise only) is an HTTPS service that Anthropic calls for a verdict. It can receive prompt frames, tool call frames and, with file checks on, file frames. All three take the same verdict body under the same rules, so a single serializer can produce every response: HTTP 200 with JSON whose required `action` is `"allow"` or `"deny"`.

The effect of the verdict varies by frame.

| Frame | `allow` | `deny` |
| --- | --- | --- |
| Prompt | Inference proceeds | Inference is rejected |
| Tool call | The tool calls run and the response continues | All the tool calls stop and the response ends |
| File | The file proceeds | The upload is refused |

**Tool calls.** A deny ends the response with the same error that a denied prompt gets, including the server's `deny_reason`. Any text delivered before the first tool call stays with the user, because it is not taken back.

**Files.** After a deny, Anthropic doesn't store the file or hand that copy to Claude. Text that the app extracts on its own and sends with the message might still get through.

**User messaging.** Write `deny_reason` for the end user and keep it within 500 characters, since longer values are truncated. Don't rely on it for file frames, where it might not reach the member. Setting it on an allow has no effect.

**Extra output.** The shared serializer may add fields of its own beside the documented ones, as Anthropic ignores unknown fields. The whole body has to stay uncompressed and within the 64 KiB that Anthropic reads.